**Q: My Claude batch says it's done, which is great, but I'd love a quick tally of what worked and what failed without reading through every result. Does that exist?**

Yes, the batch object has a `request_counts` field for this. In the Claude Cookbook's batch processing tutorial (October 8, 2024), which calls the Message Batches API through the Python SDK's beta methods, it reports how many requests are in each of five states: `succeeded`, `errored`, `processing`, `canceled` and `expired`.

```python
batch = client.beta.messages.batches.retrieve(batch_id)
counts = batch.request_counts
print(counts.succeeded, counts.errored, counts.processing,
      counts.canceled, counts.expired)
```

`client` is an `anthropic.Anthropic()` instance and `batch_id` is your batch's `id`. The tutorial's four-request batch showed `processing=4` while running, then `succeeded=4` with zeros in the other four fields at the end.